**SSO in GitLab's Claude for Work rollout**

SSO, or single sign-on, is the feature that Anthropic's GitLab case study names as an example of what helped GitLab bring Claude for Work (the Claude Enterprise plan) to its internal team members. According to the case study, features like SSO greatly streamlined the rollout. They made it both easier and more secure for GitLab to control team member access to Claude.